**Worked example: rolling back a Plugin through the Claude API**

Suppose an organization owns a Plugin with three uploaded versions, and an administrator decides that members should go back to the second. The Claude API's organization Plugins resource handles this in a few calls.

The administrator first retrieves the Plugin by its ID with Get Plugin, then fetches the history with List Plugin Versions. Versions arrive newest first, so the third upload leads the list and the second follows it. Get Plugin Version then retrieves the second version by its ID. The same endpoint can also return a Plugin's newest version.

```
GET /v1/organizations/plugins/{plugin_id}
GET /v1/organizations/plugins/{plugin_id}/versions
GET /v1/organizations/plugins/{plugin_id}/versions/{version}
```

The rollback itself is Update Plugin, which switches the stored version that members of the organization are served. It applies to organization-owned Plugins.

```
POST /v1/organizations/plugins/{plugin_id}
```

This call pins the served version. If the team later uploads a fourth version through the API, that version is stored, but members continue to receive the second. There is currently no way to undo the pinning, in the API or in claude.ai.

Delete Plugin, `DELETE /v1/organizations/plugins/{plugin_id}`, would not accomplish a rollback. It permanently removes the Plugin with all of its versions, matching an administrator's deletion in claude.ai, and it works on Plugins owned by the organization or by a member, even one who has left. A Plugin should not be deleted merely because the team's pipeline did not create it, as a member or an administrator might have added it in claude.ai.